Sending the same report along with many Messages API calls would mean uploading it over and over. Claude Platform avoids the repetition by letting a developer upload the file a single time and then name it by ID inside a content block, using the `file_id` field. An application that asks Claude several separate questions about one PDF can reuse that ID in every request. The feature that provides this upload-once, reference-many pattern is the Files API.